**A folder delete that gets blocked instead of prompting**

Lucía runs Claude Code in auto mode, where a safety check looks at Claude's actions. She wrote an ask rule, a permission rule that makes Claude Code prompt her, for recursive deletes. While Claude cleans up an old project, a delete of a whole folder tree is blocked, and her rule's prompt doesn't appear.

Her rule is still working. Claude Code 2.1.352 (December 17, 2026) changed auto mode to block a recursive delete that its safety check flags, even if an ask rule covers the command. This applied where the user can allow a blocked command.

If she wants the delete to go ahead, there are two steps. She first allows a retry of the blocked command, and then the ask rule's prompt opens for her answer.